Greta, a contractor setting up an agent for a publishing house, copied a command that saves a style note for the agent. The command expects an Anthropic API key, yet the client works through Google Cloud and has set her up with the gcloud command-line tool.

Her command is Create a Memory in the Claude API, which writes a text document into a memory store and uses the beta header `anthropic-beta: agent-memory-2026-07-22`. The example for the direct Claude API authenticates with `Authorization: Bearer $ANTHROPIC_API_KEY`. The example for Google Cloud (Anthropic managed), which goes to `claude.googleapis.com`, keeps the `Authorization: Bearer` form and fills it with a Google access token printed by the gcloud CLI:

```bash
-H "Authorization: Bearer $(gcloud auth application-default print-access-token)"
```

Greta replaces the API key header with this line when she targets the Google Cloud URL.